**Pipeline and forecast skills in Anthropic's sales plugin**

The sales plugin in Anthropic's knowledge-work-plugins GitHub repository is designed primarily for Cowork, Anthropic's agentic desktop application, and it also works in Claude Code. Its skills run when a request matches them or when they are called by name. Six of them form the group called "Pipeline and forecast": `pipeline-review`, `crm-hygiene-check`, `forecast`, `team-pipeline`, `rep-context` and `win-loss-review`.

Two of the six examine the state of the pipeline. The `pipeline-review` skill goes stage by stage and reports on health in terms of coverage, aging, conversion and at-risk deals. The `crm-hygiene-check` skill audits opportunities for missing fields, stale dates and stage mismatches, and that audit is read-only.

The `forecast` skill produces the commit, best-case and pipeline narrative that a seller brings to a forecast call or to a 1:1 (a one-on-one meeting) with a manager. A request such as this one starts it:

```
Write my forecast for this quarter
```

The skill then reads the open opportunities, or an uploaded pipeline export, and writes that narrative along with what changed and where the risk is.

Sales leaders have two skills of their own. With `team-pipeline`, a leader sees a team's pipeline by rep and stage, including at-risk deals and coaching moments. With `rep-context`, the leader prepares for a 1:1 with one rep by reviewing pipeline, recent activity and where that rep may need help.

The sixth skill, `win-loss-review`, looks at recently closed deals for patterns: where deals are lost, which objections are common and what wins.